**Sharing tested instructions across clients**

When several clients or use cases need the same well-tested instructions, keeping those instructions on a Model Context Protocol (MCP) server lets all of them draw on one definition. Each client requests the content and passes its own arguments, such as a document ID, so the shared text adapts to the situation at hand. A server that offers this becomes more versatile. The MCP feature providing these shareable, parameterized message sets is prompts.